`content_unavailable` is a boolean on each entry in Anthropic's Compliance API remote session messages, false by default. It is true when stored content could not be decrypted or exceeded the server's per-event size bound, and `content` is then empty. This separates withheld content from an absence of content. It is also true on an entry that is not a message and stands in for stored records the endpoint does not return. For a session returned as the user's chat messages, it is true on a message whose text is withheld and on an entry standing for withheld tool calls.